A corporate counsel on a small company legal team faces a queue of documents that must go out quickly and wonders which ones an AI assistant could draft. Anthropic's guide "Claude for the legal industry" says Claude speeds up drafting for in-house departments, leaving counsel more time for work that requires judgment. Its illustrative list covers contract review and redlining against playbook, NDA triage and counterparty paper review, and privacy impact assessments and data subject requests. It continues with outside counsel billing review and matter management, marketing copy and product feature review, and board materials preparation and corporate governance tasks. Regulatory monitoring and compliance updates complete the list. The guide notes that in-house documents are reviewed before going to the business or to outside counsel.